**Getting both a reason and a pass/fail grade for a RAG answer**

To score a retrieval augmented generation (RAG) system, one model can check another model's output against a reference and report its reasoning along with a binary grade. Anthropic's Claude Cookbook RAG guide (July 2, 2024) did this with Claude 3.5 Sonnet judging answers written by Claude 3 Haiku. The reasoning went in `<explanation>`, the grade of `true` or `false` went in `<is_correct>`, and `<content>` wrapped both:

```xml
<content>
<explanation>The Generated Answer is incorrect because...</explanation>
<is_correct>false</is_correct>
</content>
```

The guide calls the compared texts the Generated Answer and the Correct Answer, and it calls this step end-to-end evaluation.